The GitHub check in Claude Tag confirms that Claude can work with a repository it was granted. Claude Tag is Claude working in Slack channels, on Team and Enterprise plans, and this check is run after GitHub has been connected. In Slack, ask about one of the granted repositories, substituting its real name:

```text
@Claude list the open pull requests in your-org/your-repo and who each one is waiting on
```

The check passes when Claude lists the pull requests.